**My agent checks its token count after every model response and summarizes immediately if it's high. Any traps when tools are involved?**

Two. On-demand compaction (Claude API beta, header `compact-2026-09-04`) has Claude summarize the conversation when you send `"compaction": {"type": "summarize"}`, and the API rejects that request if the last `assistant` turn ends in a tool call whose results haven't been sent. When a response ends in a tool call, send that turn's tool results first and compact afterward.

The second trap is a stripped-down request. Repeat the same system prompt and tools as the rest of the conversation. On a model with preserved thinking, a mismatch invalidates the thinking in any turns you keep. Including tools is safe, because the summarization call reads their definitions and never runs one.